**What a credential script may print for Claude Desktop on 3P**

A bare token is one valid output for a script that hands Claude Desktop on 3P (third-party mode) its inference credential. The other valid output adds headers for every request:

```json
{"token": "...", "headers": {"Name": "Value"}}
```

Nothing else may appear on standard output, so a welcome banner, a prompt to the user or a log line breaks the required format. The process also has to finish with exit code `0`. These rules govern the executable configured in the `inferenceCredentialHelper` key.